**How to set up linked billing for Tessera AI**

Tessera AI is a Claude-powered platform for enterprise transformation, listed on the Claude Marketplace under "AI Enterprise Transformation". It supports linked billing, a feature in beta through which Anthropic bills a customer for the Claude usage that takes place in Tessera AI.

1. **Check who bills your organization.** Linked billing is available if Anthropic bills your Claude Platform organization directly.
2. **Link the organization.** When that condition is met, you can link your Claude Platform organization in Tessera AI.
3. **Expect the Claude charges from Anthropic.** After linking, Anthropic is the party that bills you for Claude usage in Tessera AI.
4. **Choose how to pay.** You can draw on an existing Anthropic commitment, or you can pay as you go.
5. **Do not count on every credit.** Some credits can't be used with linked billing.
6. **Account for the subscription on its own.** Any subscription that Tessera AI charges is billed separately.

Steps 3 and 6 together mean that a linked customer can face two distinct charges. One is the Claude usage, which Anthropic bills. The other is whatever subscription Tessera AI charges, which is not folded into that usage bill. A company with an existing Anthropic commitment can therefore apply it to the Claude usage in Tessera AI, while any Tessera AI subscription remains a separate item.